**Q: I keep seeing "agent proxy profile" in our activity feed and nobody on my team can tell me what it is. What is one, and what gets recorded when it's made?**

A Claude Code agent proxy profile is a named, reusable bundle of access policy. Administrators bind profiles to parts of the organization.

When one is created, the Compliance API activity feed (GET `/v1/compliance/activities`) gets a `ccr_agent_proxy_profile_created` activity that identifies the profile in three ways. `profile_id` is its ID, shaped like "capp_01HX...". `display_name` is the name it had at creation time. `slug` is a URL-safe identifier that is unique within the organization. The profile's bind and delete activities also carry `profile_id`, which makes it the field to join on.